**Q: My Managed Agents agent has a few tools I defined myself, and some of them return links. What decides whether `web_fetch` is allowed to open those links?**

Look at `url_sources.client_tool_results` in the agent's `web_fetch` config. It controls which custom tools' results contribute URLs that may be fetched. Custom tools are the `type: "custom"` entries in the agent's `tools` array. The value is a `BetaManagedAgentsWebFetchURLSourceToolFilter` or null, and null means it was not set, which allows the results of every custom tool:

```json
"url_sources": {
  "client_tool_results": null,
  "server_tool_results": null,
  "user_input": null
}
```

With those values, a link from any of your custom tools is an allowed URL source. The field appears in the agent returned by Create Agent (`POST /v1/agents`), which is in beta and needs the header `anthropic-beta: managed-agents-2026-04-01`.